**Q: Strange one: my build ran under srt on Linux with `build/` read-denied, it seemed to write fine, and afterwards the output was gone. Where did it go?**

It went into a temporary tmpfs mount. On Linux, Anthropic Sandbox Runtime (srt) covers a directory listed literally in `denyRead`, or a non-empty one matched by a `denyRead` pattern ending in `/**`, with one tmpfs. Inside the sandbox that looks like an empty, writable directory, so your command wrote there and lost the output when it exited. Files added to the directory on the host afterwards are hidden as well. A pattern-matched directory that is empty when the command is wrapped gets no mount. A matched symlink to a directory always gets one, placed on the directory it leads to.